Skipping a computer action does not remove the need to answer it. When a hand-written loop for the Anthropic Python SDK's computer toolset (beta, `computer_toolset_20260801`) passes over a `tool_use` block because an earlier action in the turn failed, it leaves out the call to the driver's `desktop.tool_result(use)` and appends an error result to its `results` list, with `use` being the skipped block:

```py
results.append({
    "type": "tool_result",
    "tool_use_id": use.id,
    "toolset_name": use.toolset_name,
    "is_error": True,
    "content": "Not executed: an earlier computer action in this turn failed.",
})
```

That dictionary is typed as a `BetaToolResultBlockParam`, imported from `anthropic.types.beta`.